`session.agent`, as returned in Python after creating a Claude Managed Agents (beta) session with `agent_with_overrides`, is a resolved snapshot. Its settings are the ones the session really runs with once the overrides are applied, so an overridden model or a cleared system prompt shows up there. Two fields keep pointing at the origin: `id` and `version` name the base agent and the version that the overrides were applied to. With them, a session can be traced to the agent it was built from.